When its token allowance runs out, a community radio station's playlist-building agent raises an exception. The music director gets a stack trace instead of a note saying which shows are programmed.

The agent uses threshold compaction (Messages API, beta `compact-2026-01-12`) with `pause_after_compaction`, so the API returns the `compaction` stop reason after summarizing older context, and the client estimates usage as compactions times the trigger threshold. At that pause the client appends the response's content as an assistant message first. If the estimate has reached the budget, a user message requesting a finish follows. In Python:

```python
if response.stop_reason == "compaction":
    n_compactions += 1
    messages.append({"role": "assistant", "content": response.content})

    if n_compactions * TRIGGER_THRESHOLD >= TOTAL_TOKEN_BUDGET:
        messages.append(
            {
                "role": "user",
                "content": "Please wrap up your current work and summarize the final state.",
            }
        )
```

The next request sends that list. The API also pauses when it writes no summary, in which case the original messages must be kept.